Piece number 26 is where roster delegation in Claude Managed Agents (beta) starts to need batches. Each delegated piece occupies a child thread, and a session holds at most 25 of them at once, so a job like checking 120 source files cannot all be in flight through the roster. Tasks of that size always call for a dynamic workflow run, a phased background execution of many agents, enabled with `workflows: {"type": "enabled"}` on the `multiagent_20261001` type (not offered on Amazon Bedrock).